**Reading a model's status notes during tool use**

Claude Fable 5, Claude Fable 5.1, and Claude Mythos 5.1 write brief progress updates between their tool calls. A developer who wants to log those notes as text, while the reasoning itself stays empty in the `thinking` field as with `"omitted"`, has a display mode for it. The response holds no more than one `thinking` block ahead of each tool call. The mode is `"updates"`, set on `thinking.display`. It launched in beta on September 1, 2026 behind the `thinking-display-updates-2026-08-18` header.